**Q: My app got a block called `text_editor_code_execution_tool_result` from Claude, and I'd like to cover every case before shipping. What can be inside it?**

Plan for four shapes. In a beta Claude Messages API response (`POST /v1/messages`), that content block's `content` field is a view result, a create result, a str_replace result, or a `text_editor_code_execution_tool_result_error` object. When it is the error, `error_code` is one of five strings: `invalid_tool_input`, `unavailable`, `too_many_requests`, `execution_time_exceeded` or `file_not_found`. The error object also has an `error_message`, which is a string or null.

```json
{
  "type": "text_editor_code_execution_tool_result_error",
  "error_code": "file_not_found",
  "error_message": null
}
```